A brand-new API key arrives for a developer at a telescope retailer, who is building a "who do I ask about this?" link beside each Claude security setting. The worry is that a key made today shows only sign-offs made from today on.

The Compliance API's Security posture results endpoint has a field for this, `attested_by`. It holds the user ID of whoever made the attestation, the recorded statement of how the organization stands on a control. It also covers attestations that predate the developer's access. The key needs `read:compliance_org_data` together with `read:compliance_user_data`, or `read:org_audit`.

The link should cope with a missing value, because the ID is readable only where the endpoint returns the field, and the response omits some attestations. The user ID is personal data, so tell the people who attest before collecting it.